**Q: Could restoring a database backup break credentials in self-hosted Claude Managed Agents? Asking before I schedule the restore.**

A: It can if your deployment uses workload authorization grants. In self-hosted Claude Managed Agents, a database restore can remove the credentials of those grants. Read the rollback rules for grants first, before you start any of the restore steps, so you know what the restore does to them.

This comes on top of the general effect of a restore, which is that everything clients have written since the backup started is discarded.